Settings in a regulatory profile can contradict each other. A digest might be set to weekly while the materiality threshold that filters it lets through fewer than one item a quarter, or a regulator might be in scope although it covers none of the jurisdictions in the company's footprint. Claude is told to point out conflicts of this kind when an edit would create them, under the customize skill of the regulatory-legal plugin in Anthropic's claude-for-legal repository.